Months ago, someone at a veterinary software vendor wrote careful instructions for Claude in the support escalations Slack channel. Now a developer is scripting an allowlist, and she hesitates to run the approval step on that channel in case it wipes those instructions.

She can run it safely. To turn Claude on in an approved Slack channel with the Claude Tag API, she sets up the channel with `enabled` set to `true` (the field is `Enabled` in C# and Go). When the channel has been set up before, it keeps its other settings, so the instructions survive. Immediately afterward she attaches each Bundle, a named set of access, that the channel needs. The Claude Tag API is a beta for Claude Enterprise organizations only.